**Q: The response matched my schema and Claude ended its turn. Can my pipeline move the ticket to done? There are async tools in the request.**

Not on that evidence alone. Structured outputs are supported with async tools on the Claude Messages API, but Claude can end its turn while a call is still running. A JSON response is therefore not always the final answer, and your ticket could close before a slow lookup has returned.

Use one of two safeguards. Give your schema a field that says whether the work has finished, for example a boolean that you name `finished`, and close the ticket only when it reports completion. Alternatively, check your application's own list of running calls and treat the response as final only when none remain.